A quality assurance supervisor at a claims-processing center has review checklists written for work done by people, and AI agents are about to produce some of that work. He asks what has to change and in what order. Boston Consulting Group (BCG), in Anthropic's 2026 State of AI Agents report, said that getting business impact from agents requires multiple changes happening simultaneously. Two of them concern him directly. First, workers at all levels will need to reskill to collaborate with agents, so the need extends beyond frontline staff. Second, quality controls and managerial systems need to evolve to handle non-human work product, meaning output created by agents. On BCG's view, his review process and his colleagues' retraining would advance at the same time.